**We're still trialing Claude Approvals in observe mode, and a few classifier runs failed. None of that gets charged, does it?**

It does. Every run of a custom classifier (`repo/<name>`) is billed by tokens to your organization's usage credits. That covers runs while your policy says `mode: observe`, runs of a classifier listed under `advisory`, and runs that finish with no answer.

Failures can also multiply the count. After an error, Approvals can start the run again by itself, more than once, and each of those repeat runs is billed. To bound what a single run spends during the trial, set `budget` in the classifier's `def.yml`, keeping in mind that the bill can exceed that figure. Claude Approvals is in public beta for Team and Enterprise organizations.